# Per-team upstreams in the Claude apps gateway

A Claude apps gateway is configured by one YAML file, conventionally `gateway.yaml`. Its `upstreams` section lists the places where inference requests go, and the gateway tries them in order, moving on when a response fails over. An administrator who wants each team's traffic to land in that team's own AWS account or Google Cloud project lists one upstream per team and adds a `groups` list to each. The names in that list are groups from the identity provider (IdP). A developer outside those groups never reaches the upstream, neither on the first attempt nor during failover. All providers accept `groups`, and every gateway replica must run Claude Code v2.1.314 or later.

```yaml
upstreams:
  - name: bedrock-payments
    provider: bedrock
    region: us-east-1
    auth: {}
    assume_role:
      role_arn: arn:aws:iam::111111111111:role/claude-gateway-bedrock
    groups: [payments-eng]
  - name: bedrock-search
    provider: bedrock
    region: us-east-1
    auth: {}
    assume_role:
      role_arn: arn:aws:iam::222222222222:role/claude-gateway-bedrock
    groups: [search-eng]
  - name: bedrock-shared               # no groups: open to everyone, so listed last
    provider: bedrock
    region: us-east-1
    auth: {}
```

Each team upstream has its own name, role and group. The gateway keeps the listed order and drops the entries that a developer can't use:

| Developer's groups | Upstreams, in order |
| - | - |
| `payments-eng` | `bedrock-payments`, then `bedrock-shared` |
| `search-eng` | `bedrock-search`, then `bedrock-shared` |
| Both | `bedrock-payments`, `bedrock-search`, `bedrock-shared` |
| Neither | `bedrock-shared` |

The position of `bedrock-shared` matters. It has no `groups` list, so it serves all developers. Placed higher in the file, it would receive a team's requests before that team's own account did.